A math tutoring app on the Claude API has a puzzling bug. After the team turned thinking on, some hard problems came back with no answer at all. Their explanations are short, so they had sized `max_tokens` to match a short explanation.

The cap counts more than the visible reply. With thinking on, `max_tokens` covers thinking and tool calls as well as text. A request can therefore spend its whole allowance reasoning about a proof, or writing a call to the app's calculator tool, and end before any answer is written.

The fix is to size `max_tokens` for everything the response contains: thinking, tool calls and final text together. The team should set it above what healthy tutoring requests use in total and leave it there as a safety stop for runaway responses.